A team on Claude Platform on AWS reads a Managed Agents thread's events using its AWS access key ID, secret access key and session token. In curl, the key pair goes in `--user "$AWS_ACCESS_KEY_ID:$AWS_SECRET_ACCESS_KEY"`, signing is set by `--aws-sigv4 "aws:amz:$AWS_REGION:aws-external-anthropic"`, and the token travels as `x-amz-security-token: $AWS_SESSION_TOKEN`. The request also sends `anthropic-workspace-id: $ANTHROPIC_AWS_WORKSPACE_ID`, `anthropic-version: 2026-10-21` and `anthropic-beta: managed-agents-2026-04-01`. Its target is `https://aws-external-anthropic.$AWS_REGION.api.aws/v1/sessions/$SESSION_ID/threads/$THREAD_ID/events`, the AWS address of the beta List Session Thread Events endpoint.